**Video SDK BYOS versus the Recording Download Pipeline**

Video SDK BYOS, short for Bring Your Own Storage, saves recordings directly to S3 without downloading them through Zoom servers. The partner-built Zoom plugin in anthropics/knowledge-work-plugins warns that its Recording Download Pipeline is not this feature. That pipeline fetches Zoom Meeting cloud recordings from Zoom and then uploads them to your storage. For true BYOS, the plugin refers readers to its `zoom-video-sdk` skill.